**I've been reading through the private-equity plugin in Claude for Financial Services. I assumed the `unit-economics` command only works out an LTV/CAC ratio. Is that all it does?**

No, its scope is wider than one ratio. The `unit-economics` command in Anthropic's `anthropics/financial-services` repository first tells Claude to load the skill of the same name, `unit-economics`, and then names four things to analyze: customer economics, ARR (annual recurring revenue) cohorts, net retention and revenue quality. The instruction in the command file reads:

```
Load the `unit-economics` skill and analyze customer economics, ARR cohorts, net retention, and revenue quality.
```

LTV/CAC, the ratio of customer lifetime value to customer acquisition cost, does appear in the command's description, where it is listed alongside ARR cohorts and retention. According to the repository's README, every output is staged for human sign-off.